The LogMeIn Resolve connector for Claude gives IT teams a view of their whole estate at once, according to its Claude marketplace listing. Device health, alerts and inventory appear across every account and tenant the team manages. The listing also says the connector answers hardware and software inventory questions on the spot, such as what is deployed, where, and on which version.